`system_rerendered`, `tool_set_changed` and similar `pattern` words name the causes of a preserved-thinking prefix break on the Claude API. A prefix break happens when the conversation before a replayed `thinking` block differs from what the block's `signature` recorded. The API's diagnosis header and the `prefix_diff.py` script, from the preserved-thinking migration workflow, use the same pattern words. The script adds attribution lines that locate the edit, for example:

```
system[i] changed at char N
```

Its `--scan` option reports heuristic leads in the harness code.